**Why don't I always see `max_uses_exceeded`?**

*My handler scans web fetch results for `max_uses_exceeded`. After moving to `web_fetch_20260318`, going over the cap sometimes shows up as a failed code run. Did something break?*

No. The symptom depends on how the fetch was called. `max_uses` limits web fetches per turn in the Messages API, and exceeding it surfaces in two ways. When Claude calls web fetch directly more times than allowed, the `web_fetch_tool_result` is an error with the `max_uses_exceeded` error code. When Claude calls web fetch from code execution more times than allowed, the code execution run ends with an error. Your version supports dynamic filtering, where Claude 4.6 and later models and Claude Mythos Preview filter fetched content using code execution, so your handler should cover both cases.